The mode selected in the Claude VS Code extension determines whether Claude asks before a lookup, meaning a check of the user's recent terminal commands or open tabs. In Auto, which is the default, and in Plan or Bypass permissions mode, Claude might not ask first. Manual mode and Accept edits mode work differently: there Claude asks before it looks. Anthropic described this behavior in the Claude changelog on December 13, 2026.